Before shipping a proxy release, you want proof that it leaves conversation history intact on its way to the Claude API. On Claude models with preserved thinking, altering an earlier message, the tool list or the system prompt can invalidate later thinking, and the request then fails the prefix check. A good test makes that failure come back as an error on all such models, so nothing slips by. You get that behavior by setting `prefix_mismatch_behavior` to `"error"`, which is equally suited to testing gateways and client libraries.